Every few weeks, the finance team at a retailer adds another Plugin to the company's shared collection, and the operations manager is tired of configuring each newcomer by hand. She wants one rule to cover the whole collection, now and in future.

Update Plugin Marketplace, a beta organization endpoint in the Claude API, does this. It sets the default installation setting of a plugin marketplace, the place where Plugins live:

```
POST /v1/organizations/plugin_marketplaces/{marketplace_id}
```

Once the default is set, each Plugin in the marketplace that has no setting of its own takes the default as its organization-wide setting. Plugins added later are included, which removes her recurring chore.

Two conditions apply. The endpoint is for the organization's own marketplaces, so she uses the ID of the company's shared one. The default also reaches only Plugins that lack their own setting.